**Handing Claude the data before it asks**

*New developer:* Every session of my Claude API coding assistant opens with Claude calling tools to list the directory and read the README. Can I just give it those up front?

*Answer:* Yes, and the technique is called prefetching. When a task's first tool calls are predictable, your application runs them before the first model call and puts the results into the first user turn, so the model calls that would have requested them go away. The price is more input tokens on each call that remains, since those results are now part of what Claude reads. Time the change before adopting it, covering both typical and slow runs.